**Q: What does the "Default Attack Surface Reduction" part of the Claude Security plugin actually do?**

Default Attack Surface Reduction is stage 1 of the pipeline in the attack-surface-analysis skill, part of Anthropic's Claude Security plugin for Claude Code. Its instructions are in `default-attack-surface-reduction.md` in the `anthropics/claude-plugins-official` repository. The stage tells Claude to do five things. It finds code that is reachable in the default configuration but unused by any default functionality. It proves that reachability with a code trace. It gates the code, putting it out of reach with zero change to default behavior. It writes a regression suite that tests those gates. Finally, it measures the reduction in attack surface.